Claude 2 and Claude 2.1 used the API model IDs `claude-2.0` and `claude-2.1`. Anthropic notified developers of their upcoming retirement on January 21, 2025, and the retirement took place on July 21, 2025. On Anthropic-operated platforms, including the Claude API, requests naming either ID fail. Neither name contains "Opus", but the recommended replacement for both is an Opus model, `claude-opus-4-8`.